Platform support for Claude Managed Agents, which replaces hand-written agent loops with managed infrastructure, covers four options, each in beta:

- Claude API
- Amazon Bedrock
- Claude Platform on AWS
- Claude Models on Google Cloud (Anthropic managed)

Amazon Bedrock carries a caveat for anyone migrating an agent: some of the general migration steps do not apply there as written, so the Bedrock-specific guidance for Managed Agents should be read first.